The new deal valuation workflow in Claude's Databricks integration might draw on three workspace resources, shown here for an example private equity firm. Genie, which translates plain English into SQL, queries market comparables for similar-sized companies in the target's sector to set valuation benchmarks. The Unity Catalog function `estimate_debt_capacity()`, written by the example firm and not built into the connector, models leverage scenarios and stress-tests covenant compliance. AI Search (formerly Vector Search), a semantic search over indexed documents, looks through the due diligence index for value creation playbooks and precedent transactions.